Getting from a list of paying customers to a description of who is worth pursuing takes five moves in order: gathering all customers along with their revenue, ordering them by value rather than revenue alone, isolating the highest and lowest quarters of that order, identifying how those two groups differ, and writing the result in words the owner uses. This sequence is the Ideal Customer Profile method of the lead-finder skill, which belongs to Anthropic's Small Business plugin.